Test failures keep piling up for a ski-resort booking app whose Claude Haiku 4.5 agent writes code almost exclusively. It starts editing at once and seldom asks the stronger model it was given for a plan.

That stronger model comes through the advisor tool, in beta under the header `advisor-tool-2026-03-01`. The tool entry looks like this in Python:

```python
tools = [
    {
        "type": "advisor_20260301",
        "name": "advisor",
        "model": "claude-opus-5-6",
    }
]
```

Claude Haiku 4.5 applies the default guidance conservatively, yet on coding workloads an early consult is reliably worth its cost. Anthropic's Haiku coding system prompt block pushes for that early call and replaces the standard timing and advice blocks. A close variant raised Haiku pass rates on an internal coding benchmark by roughly 7.5 percentage points over the built-in default. The gain is specific to coding: the block costs accuracy on lookup-heavy work, roughly 4 points on a browse-comprehension benchmark.